An on-call engineer at a freight dispatch company is writing a runbook. Their route-planning service lets one model draft schedules and consult a second for strategy, and after configuration changes it sometimes fails with `400 invalid_request_error`.

The service uses the Claude API's advisor tool (beta, type `advisor_20260301`), so the runbook needs two checks on the model choice.

First comes the pairing. The advisor (the `model` inside the tool entry) must be at least as capable as the executor (the request's top-level `model`) and must be a valid pair for it. A `claude-opus-4-8` executor accepts `claude-opus-5-5` as advisor but does not accept `claude-opus-4-6`.

Second comes data retention. Some advisor models, such as Claude Opus 5.6, require it, and an organization that doesn't meet the requirement gets the same 400 even when the pairing is valid. In that case, set the advisor's `model` to `claude-opus-5-5`.